**Resuming a saved conversation with preserved thinking**

A resumed conversation on the Claude API is simply the next request in that conversation. For models with preserved thinking, such as Claude Opus 5.6 and Claude Haiku 5.5, this means `system`, `tools`, and the earlier `messages` must carry the values they had before the pause. To make that possible, save both what your code sent and what the API returned, then send exactly that stored content. Changing any of the three can invalidate the thinking that follows the change.